**`/usr/share/doc/cma-dispatcher` and `/usr/share/doc/cma-sandbox`**

These two directories hold the license information inside the images for self-hosted Claude Managed Agents sandboxes. In the `cma-dispatcher` image, `/usr/share/doc/cma-dispatcher` contains the license of the `sandboxes/` directory, and its `third_party/` folder has the license of every Go module compiled into the binary. In the `cma-sandbox` image, `/usr/share/doc/cma-sandbox/THIRD_PARTY_NOTICES` lists each Alpine package with its license and says where the source of the GPL and LGPL ones is. Beside it, `licenses/` holds the text of each license named, and `ant/` holds the licenses of `ant`, Go and every module compiled into it.